**The `@tool` decorator's arguments (Claude Agent SDK, Python)**

`@tool` in the Claude Agent SDK takes three explicit arguments: the tool's name, its description and its schema. What the developer writes in them is what the model sees.

```python
@tool(
    "check_policy",
    "Look up the expense policy for a category. Returns the approval limit. Valid categories: meals, travel, software, other.",
    {"category": str, "amount": float},
)
```

The OpenAI Agents SDK takes a different approach. Its `@function_tool` decorator derives the tool schema from the function's type hints and its docstring.